**`JSON.parse` for raw SSE and cURL clients**

`JSON.parse`, applied strictly, is the middle of three steps for a client that reads the Claude API's server-sent events (SSE) without an SDK. First the client joins the `partial_json` fragments of a tool call. Then it parses the complete text:

```js
const input = JSON.parse(accumulated); // accumulated = joined partial_json fragments
```

Last, it validates `input` against the tool's schema. All three are needed for tools that set `eager_input_streaming: true`, since the server has not checked their parameters.